**Q: We use External Storage with the Claude API. Is there an event for when something goes wrong with our bucket, and another for when it's healthy again?**

There is one for each direction in the Claude API's beta webhooks. `external_storage.failed`, typed as `BetaWebhookExternalStorageFailedEventData`, reports an External Storage whose bucket failed Anthropic's check. `external_storage.recovered`, typed as `BetaWebhookExternalStorageRecoveredEventData`, reports that the bucket passes the check again.

```json
{
  "type": "external_storage.recovered",
  "external_storage_id": "estrg_...",
  "organization_id": "...",
  "id": "..."
}
```

Those four fields are the whole object for both events. `external_storage_id` is an `estrg_...` ID that names the affected External Storage, `id` is deprecated, and `workspace_id` is absent, so your handler should not expect it.